A student named Wen opens `mcp_client.py` in the Claude Academy course "Introduction to Model Context Protocol" and gets confused. Two things in the file seem to talk to the server, and she can't tell which one she is supposed to write and which one comes from a library.

The Model Context Protocol (MCP) client in that file has two components. The first is the MCP Client, a custom class that the developer writes to make using the session easier. The second is the Client Session, which is the actual connection to the MCP server and is part of the MCP Python SDK. Wen authors the class and takes the session from the SDK. Methods on her class pass work to the session, as this one does:

```python
async def list_tools(self) -> list[types.Tool]:
    result = await self.session().list_tools()
    return result.tools
```